Jamal finished the lesson on staying in control of AI interactions, saw a message congratulating him on completing the course, and closed the tab. Now he wants proof of completion for his own records and cannot find any.

In Claude Academy's AI Fluency for Students course, the completion badge is earned by taking the final quiz. That quiz is not part of Lesson 5, "Being the human in the loop." It sits in the next lesson. Lesson 5 ends by congratulating learners and recapping what they gained, which explains why Jamal thought he was done.

To get the badge, he needs to return to AI Fluency for Students on Claude Academy, open the lesson that follows Lesson 5, and take the final quiz there.